**Q: I'm modeling a growth-stage company that loses money. I believe Anthropic's 3-statement-model skill doesn't count a negative net margin as an error. True?**

True. The margin reasonability flags in the formatting reference of the 3-statement-model skill, from the GitHub repository anthropics/financial-services, label a Net Margin below 0% as a FLAG for net losses, with the note that these "may be acceptable in growth phase." The result is still flagged, and the wording is "may be", so acceptability is not automatic.

A different net margin condition does carry the ERROR label. When Net Margin is greater than Gross Margin, the skill marks it as an ERROR that signals a formula issue in the model.